**What processing does the SDK apply to the URLs my browser driver reports? Some of my tabs hold huge `data:` URLs.**

Very little. The browser toolset in the Anthropic Python and TypeScript SDKs (beta) doesn't parse those URLs. It replaces line breaks and other control characters with spaces, trims the ends, and cuts each URL at 4,096 characters. Otherwise Claude reads them as your driver wrote them.

This covers each tab's URL, each download's URL, and the URL returned by `navigate`. So the contents of your `data:` URLs reach Claude, up to that length. A `file:` URL's path gets through too, and so does a username or password embedded in a URL.